A systems administrator at a university is asked what would stop a hijacked AI coding agent from rewriting system files or pulling down malicious software on a lab workstation. For Claude Code, Anthropic's answer is sandboxing built on operating system-level features, resting on two boundaries. Filesystem isolation ensures that Claude can access or modify only specific directories, which Anthropic calls particularly important for keeping a prompt-injected Claude from modifying sensitive system files. Network isolation ensures that Claude can connect only to approved servers, which prevents a prompt-injected Claude from leaking sensitive information or downloading malware. Anthropic described both boundaries on October 8, 2025, as the basis of two new features: the sandboxed bash tool and Claude Code on the web.